The replacement procedure for a legacy workspace key on Claude Platform, when the successor is a personal or service account key, runs in four ordered steps:

1. Decide the key type: personal for a tool only you run, service account for a shared or unattended workload.
2. Create the new key.
3. Deploy it where the integration reads its key.
4. Retire the workspace key, which happens only once the new key is deployed.